A Claude API request that sets the thinking `type: "enabled"` and supplies `budget_tokens` is using manual thinking. On Claude Opus 4.6, launched February 5, 2026, that approach is deprecated. The configuration Anthropic recommends for this model instead looks like this:

```
thinking: {type: "adaptive"}
```

This setting is called adaptive thinking, and it is the form to choose when updating a manual thinking request for Opus 4.6.